A cheese importer has verified `example.com`, and its buyers abroad use `eu.example.com`. The developer of an onboarding checklist wants to tick a box when a buyer enrolls a device, and hopes last month's enrollments will fill in too.

Device enrollments are account-level activities in the Compliance API Activity Feed, recorded only for members on domains that the parent organization has verified. Subdomains count separately, so `eu.example.com` needs its own verification through the **Verify your domain(s)** step in [Set up single sign-on (SSO)](https://support.claude.com/en/articles/13132885-set-up-single-sign-on-sso).

Recording begins at verification. Last month's enrollments won't be backfilled, so the checklist can only track new ones, read with a parent organization key. If the parent organization requires SSO, verifying extends that requirement, for the same products, to everyone on `eu.example.com`, and people missing from the identity provider can't sign in.